A museum registrar starts a long cataloguing job with Claude ten minutes before a staff meeting. She asks a coworker whether she has to skip the meeting and sit at her screen until it ends.

She does not. Claude Cowork tasks can run for a while, and how long depends on their complexity. Anthropic's Claude Cowork product guide leaves the choice to the user: "monitor them if you want, or close the window and come back when Claude is done." The registrar can go to her meeting and return to the result. One system requirement still applies while she is away: Claude Cowork needs an active internet connection throughout the session. On a quieter day she could watch, since Claude walks through each step as it works.